Seven necessary cookies on anthropic.com and claude.com come from YouTube, and visitors cannot refuse them. Sorted by lifespan, the session-long security cookie is `YSC`. At 6 months are two functionality cookies, `__Secure-ROLLOUT_TOKEN` and `VISITOR_PRIVACY_METADATA`, a support preferences cookie, `__Secure-YNID`, and a security advertising cookie, `VISITOR_INFO1_LIVE`. The two security cookies lasting 13 months are `__Secure-YEC` and `__Secure-YENID`.